A small business owner who has no mail connector set up can still answer all job applicants by pasting and sending the messages by hand. What the owner receives is the grouped list, containing the full text of each message marked with the name of the person it is for. According to the hiring-screener skill in Anthropic's Small Business plugin, which defines this approach, the result is not degraded, because the real work lay in writing the messages and sorting the candidates.